An engineering manager at a game studio tried asking an automated reviewer to check a change twice. The second answer repeated the first list in new words, and her team had to compare the two by hand. She wants a follow-up pass that yields only additions and is allowed to come back with nothing.

That rule is written into `prompts/again.md`, part of the pull request review crew in anthropics/claude-quickstarts, where Claude agents review pull requests. After sending the agent back over its review, the prompt says:

```
Report only findings that are not in your earlier answers. An empty list is right if there are none.
```

The first sentence excludes anything that the agent has already reported. The second names an empty list as the correct result when the extra pass turns up nothing new, so the agent is not required to produce a finding.